# Code Review: A Python Lookup Table for MCP SEP Statuses

A contributor submitted a small Python dictionary for an internal dashboard that explains the status of each Specification Enhancement Proposal (SEP), the mechanism for proposing major changes to the Model Context Protocol (MCP).

```python
STATUS_MEANING = {
    "Draft": "Has a sponsor, in informal review",
    "In-Review": "Ready for formal review by Core Maintainers",
    "Accepted": "Accepted, awaiting reference implementation",
    "Final": "Finalized, reference implementation complete",
    "Rejected": "Rejected or withdrawn",
}
```

**Comment 1: the table is incomplete.** It has five keys, but MCP defines eight SEP statuses. The full set is Draft, In-Review, Accepted, Final, Rejected, Withdrawn, Superseded and Dormant. A SEP carrying any of the last three would have no entry here, and indexing the dictionary with it would raise a `KeyError`.

**Comment 2: two outcomes are merged.** The text for `"Rejected"` folds in withdrawal, which is a separate status. Rejected means the Core Maintainers turned the SEP down. Withdrawn means the author took it back. Showing one description for both would hide who ended the proposal and could tell readers that the Core Maintainers ruled against a SEP when its author withdrew it.

The revised version covers all eight and keeps the two outcomes apart:

```python
STATUS_MEANING = {
    "Draft": "Has a sponsor, in informal review",
    "In-Review": "Ready for formal review by Core Maintainers",
    "Accepted": "Accepted, awaiting reference implementation",
    "Final": "Finalized, reference implementation complete",
    "Rejected": "Rejected by Core Maintainers",
    "Withdrawn": "Withdrawn by the author",
    "Superseded": "Replaced by a newer SEP",
    "Dormant": "No sponsor, closed after 6 months",
}
```